**My token has `org:admin`, so I figured it could edit any Workload Identity Federation issuer in my Claude organization. Why can't it update the one our admin automation uses?**

The `org:admin` scope gets you into the Workload Identity Federation (WIF) endpoints of the Admin API, but issuer updates carry a restriction. A federation issuer registers an OIDC identity provider, and federation rules bind it to service accounts, each rule with an `oauth_scope`. An OAuth caller can't update an issuer that backs a rule whose `oauth_scope` is anything besides `workspace:developer` or `workspace:inference`.

If your automation authenticates through an `org:admin` rule, the issuer behind that rule falls under the restriction. A `POST` to `/v1/organizations/federation_issuers/{issuer_id}` from an OAuth caller can't change it. To check which rules use an issuer, call `client.organization.federation.rules.list` in the Python SDK with its `issuer_id`.